A nonprofit coordinator has three paragraphs about a river cleanup and hopes to fit all of them on a poster made with Claude. She wants to know how much of that copy is likely to suit the approach.

Very little, under the canvas-design skill in Anthropic's anthropics/skills repository. The skill has Claude write a design philosophy, an aesthetic movement described in prose, and then express it in artifacts that are 90% visual design and 10% essential text. The philosophy itself must emphasize four things: visual expression, spatial communication, artistic interpretation and minimal words. The principle behind the ratio is stated in one line: "Information lives in design, not paragraphs." Ideas are to be carried visually and not through text. For the cleanup poster, that means her three paragraphs would give way to the few words that are essential, with the design doing the rest.